Glean Agents are the AI agents offered by Glean, a context platform for enterprise AI available in the Claude Marketplace. According to Glean's listing, they pair Claude's reasoning with company context to complete multi-step tasks and take action across connected apps. An organization can build its own Glean Agents, or it can use ones that already exist.